**Printing the handoffs between models**

*Curious whether the response tells me which model bailed out and which one picked up. I use `fallbacks` on `claude-fable-5-2` and parse with jq.*

It does. With the Claude API's beta refusal fallbacks, each switch point appears in `content` as a block of type `fallback`, one per model that ran and declined this turn. `from.model` is the model that declined, and `to.model` is the one that continued:

```bash
echo "$response" | jq -r '.content[] | select(.type == "fallback") | "\(.from.model) declined; \(.to.model) continued"'
```

Empty output does not prove that Claude Fable 5.2 answered. Sticky turns, which a fallback model serves through sticky routing, carry no `fallback` block. To learn whether a fallback served the turn, look for a `fallback_message` entry in `usage.iterations` and confirm that `stop_reason` is not `"refusal"`.